**A conversation about where Claude Managed Agents runs its tools**

Two developers were looking at this TypeScript SDK call, which creates an environment, the configuration template that Managed Agents sessions are started against:

```ts
const env = await client.beta.environments.create({
  name: "my_env",
  config: {
    type: "cloud",
    networking: { type: "limited", allow_package_managers: true, allow_mcp_servers: true },
  },
});
```

"Which part of this says whose machines run the agent's shell commands?" the newer developer asked.

"`config.type`. With `"cloud"`, tools execute in containers in Anthropic's infrastructure. With `config: {type: "self_hosted"}`, they execute in ours."

"So with self-hosted we run the whole agent?"

"No. The agent loop remains on Anthropic's side. What comes over is tool execution, meaning `bash`, file operations and code. Those run in a container we control, and the link is a worker that polls outbound."

"Would I copy the `networking` block across? I like that `limited` denies traffic by default."

"It doesn't apply to a self-hosted environment. Egress from that container is ours to control, so any restriction has to come from our own infrastructure."

"And the files and repositories we attach to sessions?"

"Don't assume they carry over as they are. Mounting `file` and `github_repository` resources behaves differently when self-hosted, and so do memory stores. Check that behavior before switching."

The newer developer scrolled through the call again. "The arguments are just `name` and `config`. I expected to see `managed-agents-2026-04-01` somewhere."

"The SDK adds that value for us when we call `client.beta.environments.create`."